**Steady releases or the newest ones**

Two engineers at a payments startup disagree. Rafael wants his tools calm and is happy to wait a few days if that avoids a badly broken version. Lena wants each new version the moment it exists. Both install their software with Homebrew.

Claude Code has two Homebrew casks, or packages, one for each preference. The `claude-code` cask tracks the stable release channel, which is typically about a week behind and skips releases with major regressions. Rafael installs it like this:

```bash
brew install --cask claude-code
```

The `claude-code@latest` cask tracks the latest channel and receives new versions as soon as they ship, which is what Lena wants.

Neither cask updates itself. Rafael runs `brew upgrade claude-code` and Lena runs `brew upgrade claude-code@latest` to get the latest features and security fixes.